**A follow-up question without rereading the codebase**

Tomasz inherited a large web service and used the Claude Agent SDK to have a helper agent catalog every API endpoint. Now he wants the three most complex ones. His workaround is to launch a new helper and paste in the earlier summary, but the summary lacks the detail that the first helper saw in the files.

The helper is a subagent, a separate agent instance whose tool calls and results stay inside its own conversation; only its final message returns to the parent. The Agent SDK can resume a subagent so that it continues where it left off rather than starting fresh. A resumed subagent retains its full conversation history, including all previous tool calls, results, and reasoning.

Tomasz captures the session ID and agent ID from the first query, passes the session ID as `resume` in a second `query()` call, and names the agent ID in the prompt.